# Prompt cache lifetimes in Claude Code

Claude Code divides its requests into two groups for prompt caching, and each group has its own settings key for the cache lifetime, meaning how long the prompt cache holds that group's requests. Both keys require Claude Code v2.1.242 or later.

The first group is the main conversation. It consists of interactive turns, `-p` turns, and Agent SDK turns, along with the helpers that Claude Code runs inline with those turns. The key `promptCacheTtl` governs it.

The second group is everything outside the main conversation: subagents, workflows, and Claude Code's own background and helper requests, such as compaction and session titles. The key `subagentPromptCacheTtl` governs it. Its name mentions only subagents, but its reach is wider than that.

Each key takes one of two strings, `"5m"` for five minutes or `"1h"` for an hour. Either key can go in any settings file: User (`~/.claude/settings.json`), Project (`.claude/settings.json`), Local (`.claude/settings.local.json`), or Managed, which an organization deploys. Both are unset by default, and in that state each request gets its default lifetime.

The choice is a trade-off. An hour keeps the cache warm across longer breaks, but the API bills every cache write at a higher rate than it does at the five-minute lifetime.

Because `subagentPromptCacheTtl` covers exactly the requests that `promptCacheTtl` leaves out, setting both keys chooses a lifetime for every request Claude Code makes. This `settings.json` keeps the main conversation on one hour and subagents on five minutes:

```json
{
  "promptCacheTtl": "1h",
  "subagentPromptCacheTtl": "5m"
}
```